A public launch became possible for one sales-asset startup after a model upgrade, according to its chief executive. She said that the product worked once Opus, meaning Anthropic's Claude Opus, had been put in, and for her the change marked an inflection point. The executive is Jaleh Rezaei, who co-founded and leads Mutiny, the North American company whose agents create branded materials for go-to-market teams.